# Claude on Google Cloud: what the course is and how it is organized

Claude Academy offers a course called "Claude on Google Cloud" about working with Anthropic models through Google Cloud's Agent Platform. Its scope runs from setup through prompting, tool use, RAG (retrieval augmented generation) and agents to production deployment patterns. The intended audience is developers who want to add AI features to their apps.

Much of the course is implementation work. Learners implement core API features, with streaming and tool use among them, and they build systematic pipelines for evaluating prompts. They also come to understand RAG systems and investigate agent architectures.

Eight sections make up the course, listed in this order:

1. Accessing Claude with the API
2. Prompt evaluation
3. Prompt engineering techniques
4. Tool use with Claude
5. Retrieval Augmented Generation
6. Features of Claude
7. Model Context Protocol
8. Agents and workflows

Several of these titles match the stated activities closely. Prompt evaluation pipelines correspond to the second title, tool use to the fourth, RAG systems to the fifth and agent architectures to the eighth. Two of the eight titles concern prompts: one is about evaluating them and the other about techniques for engineering them.

A developer who is building an application, wants Claude inside it, and plans to reach the models through Google Cloud's Agent Platform is the person "Claude on Google Cloud" was written for.